**Test plan: fixtures for a parser of tool-use events**

A client for Claude Managed Agents (beta) that reads permission results should be tested against each event shape. Two fields matter. `evaluated_permission` is the outcome of the permission check (`"allow"`, `"ask"`, or `"deny"`), and it is recorded under any policy on `agent.tool_use`, `agent.mcp_tool_use`, and `agent.custom_tool_use` events. `evaluation` is an object whose `type` names the policy that produced the outcome.

**Fixture 1, fixed policies.** Pair `{"type": "always_allow"}` with `"allow"`. Pair `{"type": "always_ask"}` with `"ask"`, and assert that the parser marks the call as paused for approval.

**Fixture 2, a high-risk denial.** This is a `bash` call under the `auto` policy, where the server evaluates each call:

```json
{
  "type": "agent.tool_use",
  "id": "sevt_01pqr...",
  "name": "bash",
  "input": {"command": "rm -rf /workspace/reports"},
  "evaluated_permission": "deny",
  "evaluation": {
    "type": "auto",
    "evaluated_permission": {"type": "deny", "reason_code": "high_risk"}
  },
  "processed_at": "2026-03-25T14:05:12Z"
}
```

Assert that the nested `evaluated_permission.type` equals the top-level value. With `evaluation.type` set to `"auto"`, the nested object holds the server's determination and repeats the outcome, so either field can be read.

**Fixture 3, a tool that is not enabled.** Use `evaluated_permission: "deny"` with no `evaluation` key at all. The server produces this shape when the agent names a tool that isn't enabled in the session, because it denies the call without evaluating a policy. The parser must not assume that `evaluation` exists.

**Fixture 4, Amazon Bedrock.** Use an `agent.custom_tool_use` event that lacks `evaluated_permission`. On Bedrock, custom tool events carry that field only if one of the agent's custom tools sets a `permission_policy`.